**Q: Nothing in our cluster can reach `1.1.1.1` anyway. Does that matter for the init container that checks the Agent Proxy egress rule on Claude Code runners?**

It does. With the self-hosted Agent Proxy (public beta), the `wait-for-egress-rule` init container holds a self-hosted runner pod until outside addresses are blocked and the proxy answers. One of its tests is that `1.1.1.1` on port 443 is unreachable:

```bash
! connects 1.1.1.1 443 && ! connects 169.254.169.254 80 &&
```

That test passes whenever the connection fails, whatever the cause. Try the address from a pod outside the egress rule. If that pod can't connect to `1.1.1.1` on port 443, replace the address in the init container with one that such a pod can connect to on port 443.